`enable_byop` is an optional field in the payload of a Zoom Cobrowse SDK JSON Web Token (JWT). It controls Bring Your Own PIN. A value of `1` turns the feature on. A value of `0` leaves it off, and so does omitting the field altogether, according to the get-started guide in the Zoom plugin for Claude.